The list `git.private_hostnames` works alongside `git.allowed_hostnames` on a self-hosted Claude Managed Agents server. It names the allowed Git hostnames that resolve to a private address, each written without a port. No environment variable exists for it, so it goes in the server's YAML settings file: `compose.config.yaml` with Docker Compose, or the `server.config` Helm value on Kubernetes. A Git hostname that the list leaves out is reached only at its public addresses.